**Just installed Claude Code five minutes ago, and the very first thing I tried was `claude import`. It told me it's not yet available. Am I out of luck?**

Probably not. `claude import` depends on a feature flag that Claude Code fetches from Anthropic and caches on disk. If you haven't started a session since installing, the flag hasn't been fetched, so the first `claude import` can say it is "not yet available in this build" even when the feature is available to you.

Start `claude`, wait for the session to load, exit, and try again:

```bash
claude
# wait for the session to load, then exit
claude import
```

This won't help where feature-flag fetching stays off, for example on Amazon Bedrock or with `DISABLE_TELEMETRY` set.